Months ago a procurement specialist uploaded a package with instructions, a helper script and a vendor template. Claude follows the instructions but acts as if the script and template don't exist. He uses Claude Desktop in Claude for Government.

The likely cause is the upload date. A skill uploaded before Claude Desktop 2.19675.1 kept its instructions, the `SKILL.md` file, and none of its other files. To recover them, he updates the app, uploads the original file again, and selects **Upload and replace**. That step overwrites any changes he has made to the skill since the first upload, so any wording he adjusted in the meantime will be replaced by what the original file contains.